**Training and clustering in `analyze_scatac`**

`analyze_scatac`, the scATAC-seq pipeline in the scvi-tools skill's PeakVI reference (Anthropic's bio-research plugin), moves to modeling after preprocessing. It sets up the AnnData with the batch key, builds a PeakVI model with `n_latent` latent dimensions, and trains for at most 200 epochs with early stopping. The latent representation is saved in `adata.obsm["X_PeakVI"]`, and neighbors, UMAP and Leiden clustering are run on it.

```python
scvi.model.PEAKVI.setup_anndata(adata, batch_key=batch_key)
model = scvi.model.PEAKVI(adata, n_latent=n_latent)
model.train(max_epochs=200, early_stopping=True)
adata.obsm["X_PeakVI"] = model.get_latent_representation()
sc.pp.neighbors(adata, use_rep="X_PeakVI")
sc.tl.umap(adata)
sc.tl.leiden(adata, resolution=resolution)
```